**Is it safe to report progress after Claude has been thinking?**

Yes. In the Claude Messages API, an application can send a running result or a late result for an async tool call even though earlier responses contain thinking blocks. Such results extend the conversation at its end, which is why they pass the prefix check used by preserved thinking. Should that check fail for some other reason, such as an edit, the consequence varies by model.